**`BetaManagedAgentsRefreshObject`**

`BetaManagedAgentsRefreshObject` is an object in the beta Claude API that gives the outcome of a refresh-token exchange attempted during Managed Agents vault credential validation. Its `status` is `"succeeded"`, `"failed"`, `"connect_error"` or `"no_refresh_token"`. Its `http_response` field, which can be null, holds the captured HTTP error response from the token endpoint and is populated only when `status` is `failed`.

```
http_response: BetaManagedAgentsRefreshHTTPResponse or null
status: "succeeded" or "failed" or "connect_error" or "no_refresh_token"
```